An open-air cinema wants its .NET back office to answer "what's the weather at the park?" without a hand-built request-and-reply loop.

The C# SDK's tool runner (beta) runs that loop. A tool is a `BetaRunnableTool`. Its `Definition` is a `BetaTool` carrying `Name`, `Description` and an `InputSchema`, whose `Properties` is a `Dictionary<string, JsonElement>` and whose `Required` lists mandatory inputs.

```csharp
var client = new AnthropicClient();

var getWeatherTool = new BetaRunnableTool
{
    Name = "get_weather",
    Definition = new BetaTool
    {
        Name = "get_weather",
        Description = "Get the current weather in a given location.",
        InputSchema = new InputSchema
        {
            Properties = new Dictionary<string, JsonElement>
            {
                ["location"] = JsonSerializer.SerializeToElement(new { type = "string" }),
            },
            Required = ["location"],
        },
    },
    Run = async (toolUse, cancellationToken) =>
        await CallExternalWeatherService(
            toolUse.Input["location"].GetString()!, cancellationToken),
};

var runner = client.Beta.Messages.ToolRunner(
    new MessageCreateParams
    {
        Model = Model.ClaudeOpus5_6,
        MaxTokens = 1024,
        Messages = [new BetaUserMessageParam { Content = "What's the weather at Riverside Park?" }],
    },
    [getWeatherTool]
);

Console.WriteLine(await runner.RunUntilDoneAsync());
```

`ToolRunner` takes the request parameters and the tool list, and `RunUntilDoneAsync()` runs the conversation to the end. `CallExternalWeatherService` is the cinema's own code.